Provisional mode is how the `fto-triage` skill, in the ip-legal plugin of Anthropic's claude-for-legal repository, runs its freedom-to-operate triage without a configured practice profile. It starts when the user says "provisional." The triage then proceeds normally on four generic defaults: middle risk appetite, lawyer role, US jurisdiction and no playbook. Having no playbook means Claude does the full analysis instead of matching against a position list. The reviewer note and every finding block carry the tag `[PROVISIONAL]`, and the output closes by pointing the user to `/ip-legal:cold-start-interview` for calibrated results.